File names like `holdout_python_pr482.json` are how one engineer tracks test cases for a Claude pull-request review bot, packing three facts into each name. Claude Platform's hillclimb eval report has proper slots for them. In its v2 state schema, an `Example` (one row of the eval set) takes four optional fields beside the required `id`, `prompt` and `results`.

`split` is `"train"`, `"val"` or `"test"`. `tags` is a string array. `meta` holds arbitrary sidecar data in the shape `{ [k]: any }`. `attachments` lists input artifacts.

```json
{
  "id": "pr482",
  "prompt": "Review this diff.",
  "split": "test",
  "tags": ["python"],
  "meta": { "pr_number": 482 },
  "attachments": [{ "kind": "code", "ref": "inputs/pr482.diff" }],
  "results": { "baseline": [] }
}
```

Any of the four can be left off, since the renderer shows what is present and hides what is absent.